A spreadsheet and a weekly meeting are unlikely to be enough for the number of vulnerabilities that Anthropic expects security teams to face. The scale it tells them to plan for is an order-of-magnitude rise in findings, which affects intake, triage and the tracking of remediation. To cope with the sheer volume, Anthropic says some automation is worth considering, with humans kept in the loop. This advice is part of Anthropic's post "Preparing your security program for AI-accelerated offense."